The advisor tool is a beta tool on the Claude API that pairs the request's top-level model, called the executor, with a second model, called the advisor. It is a server-side tool. The client declares it in the request's tools and has no `tool_result` block to send back for it, so there is no round-trip for application code to handle.